At a paper mill, every outgoing request passes through a forward proxy, and the install that should connect a maintenance log to Claude fails from inside that network. Three setup errors of an MCP tunnel in Claude Enterprise can trace back to such a proxy.

- **401:** Check first whether the proxy removes the `anthropic-beta` header, and make it pass the header if so. Only otherwise run setup with a new token.
- **404 with a message other than `Tunnel not found`:** Check that the proxy passes `anthropic-beta`, and use images that passed the "Verify the release" checks.
- **`certificate signed by unknown authority`:** Follow the forward proxy instructions from "Choose what the forward proxy inspects". At **Continue the deployment**, pick the case for a failed setup.